# How to Check a Backend Project Against the Detection Patterns

The claude-automation-recommender skill, in the claude-code-setup plugin of anthropics/claude-plugins-official, suggests MCP servers on the basis of detection patterns. MCP (Model Context Protocol) servers connect Claude to external tools and services, and a detection pattern is a clue in the repository that points to one of them. With the plugin installed, a request like this starts the analysis:

```
"recommend automations for this project"
```

The same checks can be made by hand.

1. **Read the dependencies for database clients.** Finding `pg` or `postgres` means PostgreSQL MCP is the suggestion, and `@supabase/supabase-js` means Supabase MCP.
2. **Check for Convex in three places.** Convex MCP is indicated by `convex` among the dependencies, by a `convex/` directory, or by a `convex.json` file.
3. **Scan for scoped vendor packages.** Anything matching `@aws-sdk/*` leads to AWS MCP, and anything matching `@sentry/*` leads to Sentry MCP.
4. **Look at the remote.** A repository with a GitHub remote is a candidate for GitHub MCP.
5. **Search for the issue tracker.** Linear MCP is suggested by `.linear` or by Linear references.
6. **Confirm the fit in the detailed entry.** Sentry MCP, for instance, is described as best for error tracking and debugging. Beyond a configured `@sentry/*` dependency, the skill's reference recommends it for investigating errors during production debugging, for grouping similar issues into error patterns, and for release tracking that correlates deploys with errors.

The reference notes that its list covers common servers only, and it advises using web search to find MCP servers specific to a codebase's services and integrations.